About 80% of research sessions on Claude fall into just four categories: idea generation, data gathering, data analysis and writing. The percentage measures a share of research sessions on Claude, and the four categories are counted together to reach it. The number comes from Anthropic's report on how researchers use Claude and appears in the AI Fluency for Scientists (beta) course on Claude Academy.